No internet access for any reason, and no hunting for bugs as an end in itself: these two limits shape one stage of the Claude Security plugin's attack-surface-analysis pipeline. If Claude comes across an individual vulnerability while tracing which code is reachable early, that discovery counts as a byproduct of the work, since the goal lies in mapping early-reachable code paths. The stage that sets both limits is the Early Reachability Audit, defined in `early-reachability-audit.md`.